To run with `java -jar`, the Kotlin tutorial client for the Model Context Protocol (MCP) is packaged as one JAR that includes all of its dependencies, known as a shadow JAR. The command `./gradlew jar` is the wrong way to get it. Errors about the JDK version are a separate build problem, resolved by having JDK 17 or newer installed. The commands that produce the complete package are `./gradlew shadowJar` and `./gradlew build`.

```bash
./gradlew shadowJar
java -jar build/libs/kotlin-mcp-client-0.1.0-all.jar path/to/server.jar
```